**How-to: get long reports from Claude in flowing prose**

Four techniques are particularly effective for steering the format of Claude's responses: stating what to do instead of what to avoid, using XML format indicators, matching the prompt's style to the output you want, and writing a detailed prompt for specific preferences. A generator of quarterly analyses that needs close control over Markdown uses the fourth.

1. Add this block to the prompt. It is aimed at long-form content such as reports, documents, technical explanations and analyses.

````text
<avoid_excessive_markdown_and_bullet_points>
When writing reports, documents, technical explanations, analyses, or any long-form
content, write in clear, flowing prose using complete paragraphs and sentences. Use
standard paragraph breaks for organization and reserve markdown primarily for `inline
code`, code blocks (```...```), and simple headings (## and ###). Avoid using **bold**
and *italics*.

DO NOT use ordered lists (1. ...) or unordered lists (*) unless: a) you're presenting
truly discrete items where a list format is the best option, or b) the user explicitly
requests a list or ranking

Instead of listing items with bullets or numbers, incorporate them naturally into
sentences. This guidance applies especially to technical writing. Using prose instead of
excessive formatting will improve user satisfaction. NEVER output a series of overly
short bullet points.

Your goal is readable, flowing text that guides the reader naturally through ideas
rather than fragmenting information into isolated points.
</avoid_excessive_markdown_and_bullet_points>
````

2. Note what it still permits. Inline code, code blocks and ## or ### headings remain, while bold and italics are to be avoided. Lists have two openings: truly discrete items that read best as a list, and an explicit user request for a list or ranking. All other items go into sentences.

3. Adjust it for your model, because a prompt this strict can suppress structure that the content needs. Claude Fable 5.1 already formats sparingly, so remove the block there or replace it with a shorter formatting rule. Claude Sonnet 5.6 follows formatting instructions very closely, so take out the rules against lists if your reports should contain lists.